The owner of an online candle shop has one good photograph of a new product and a page for it on her website. She needs video ads and posts for social media, and she knows that a message for gift buyers should differ from one for people decorating their own homes.

Higgsfield AI, an AI creative production platform on the Claude Marketplace, lists campaign content among its uses. According to the listing, it can turn a product image or a URL into video ads and social content, so either her photograph or her product page's address can serve as the starting material. The listing adds that users can make variations for different audiences and channels. The shop owner could therefore prepare one version for gift buyers, another for home decorators, and further versions for each channel where she posts.